**Copying a Claude message with new content blocks in TypeScript**

Spreading a message of unknown role and swapping its content was enough before version 1 of `@anthropic-ai/sdk`. Now a system message accepts narrower content than user and assistant messages, so the code must test `role` first:

```typescript
// Before
const copy: Anthropic.MessageParam = { ...message, content: blocks };

// After
const copy: Anthropic.MessageParam =
  message.role === "system" ? message : { ...message, content: blocks };
```

Adding blocks needs the same test, as does reading the beta fields `clear_at` and `output_config`. The cause is that `MessageParam` became a per-role union.